Creation is the only request that puts all three protected webhook values under your key in one step. After that, the values separate. Any update sent to `POST /v1/organizations/webhooks/{webhook_endpoint_id}` encrypts `name` and `description`, while `POST /v1/organizations/webhooks/{webhook_endpoint_id}/regenerate_signing_secret` encrypts the signing secret. The key is the customer-managed encryption key of your default workspace, where Anthropic stores endpoints for Claude API organization webhooks (beta). Replacing the secret invalidates the old one at once, so update your receiver right away.